**What name do I give the browser tool in my request? Every tool I've defined so far needed one.**

You give it none. In the Claude Messages API (`POST /v1/messages`), browser capabilities come as a toolset, meaning one entry in the `tools` array that declares a whole family of browser members such as `navigate` and `left_click`. That entry is identified by its `type`, `browser_toolset_20260801`, and it carries no `name` field, unlike a custom tool or the `bash` tool.

```json
[{"type": "browser_toolset_20260801"}]
```

Two more fields are accepted, and both are optional. `cache_control` takes a `CacheControlEphemeral` value or null, and `configs` holds overrides for individual members of the family.